A QA tester has been handed a compiled Zoom example program and needs to point it at a test session under a recognizable participant name. She looks for where those values go. Each Zoom Video SDK Windows sample reads its settings from a `config.json` file, and the Zoom plugin's samples reference shows its shape:

```json
{
  "jwt": "your-jwt-token",
  "session_name": "test-session",
  "password": "",
  "user_name": "Bot"
}
```

There are four fields. `jwt` holds the JWT token, `session_name` names the session, `password` holds the password (an empty string in the example), and `user_name` sets the user's name. She replaces the placeholder token with a real one, enters her session name, and changes `"Bot"` to the name she wants.